Inspector Core is a new shared-code architecture in Inspector V2, the redesigned Model Context Protocol (MCP) inspector. It provides common MCP and protocol interfaces for all Inspector front-ends, which are the Web, CLI and TUI versions. The Inspector V2 Working Group charter sets the end of Q1 as the deadline for finalizing the Inspector Core architecture. That milestone covers the architecture itself; merging Core to `v2/main` is a separate criterion due at the end of Q2.